**Getting a concrete type out of a response union in the Anthropic Go SDK**

*New to this SDK. Some response values seem to have fields for several different types at once. How do I find out which one I received?*

That value is a union, meaning it can be one of several variants. The Anthropic Go SDK models a response union as one flattened struct that carries every field from every object variant. An illustrative `AnimalUnion` with `Dog` and `Cat` variants would have both `DogBreed` and `CatBreed`.

To convert, call the method named for the variant, in the pattern `.AsFooVariant()`, or call `.AsAny()` where the union has it. `.AsAny()` suits a type switch:

```go
switch variant := animal.AsAny().(type) {
case Dog:
case Cat:
default:
	panic("unexpected type")
}
```

Message content blocks use the same technique: `block.AsAny().(anthropic.TextBlock)` extracts a text block.